A hobbyist who builds small gadgets on weekends finds Anthropic's desk pet firmware on GitHub and wonders whether she can count on it for regular updates and long-term support. Before she plans a project around it, she wants to know what kind of repository it is.

The CONTRIBUTING.md of anthropics/claude-desktop-buddy answers this directly. It calls the repository a reference implementation, meaning a worked example of one device that speaks the BLE protocol described in `REFERENCE.md`. It also states that the repository is "not an actively maintained project."

For her plans, the firmware is an example to read and learn from. It shows how one device, an ESP32 desk pet, connects over BLE to Claude Cowork and Claude Code through Claude for macOS and Windows. The protocol itself is documented in `REFERENCE.md`.